**Q: I heard the Render MCP server can set up data stores too, not only web apps. True?**

Yes. Render's official MCP server, offered as the Render connector in the Claude marketplace, can provision both Render Postgres and Key Value instances. The two have parallel sets of tools. For Postgres there are `create_postgres`, `get_postgres` and `list_postgres_instances`. For Key Value there are `create_key_value`, `get_key_value` and `list_key_value`. As with the server's other actions, provisioning is scoped to the workspace you choose.